API-written summaries, produced by Claude API compaction (beta header `compact-2026-09-04`), are the kind that lets thinking in later kept turns stay valid. Models with preserved thinking, Claude Fable 5.1 among them, run a prefix check that compares returned thinking with the conversation behind it, and the check accepts the swap when the API wrote the summary, provided the conditions for kept thinking hold. A summary composed by your own code gets no such acceptance: it has replaced the messages that the thinking followed, so that thinking fails wherever the check runs, with or without on-demand compaction.